Fatima returns to a data pipeline project after a month away. She remembers setting up several guardrails for Claude but cannot recall which are switched on, and one of them needs to be off for today's task.

The Hookify plugin from the Claude marketplace has commands for both steps. To see the active rules, she runs:

```
/hookify:list
```

To switch a rule on or off, she runs the interactive management command, which enables or disables rules:

```
/hookify:configure
```

The first command reports, and the second changes which rules are enabled. If Fatima has forgotten more about how Hookify works, the plugin also includes a `/help` command, described as "Get help with the hookify plugin."